A cloud architect at a hospital network that already runs on AWS is asked how quickly a team could stand up a first working version of an AI assistant. She looks at how Banner Health did it.

According to Anthropic's case study, Banner's technology teams went from project approval to a functioning proof of concept of BannerWise, their Claude-powered AI platform, in less than 30 days, while focused on agent safety and reliability. They deployed Claude within Banner's own AWS infrastructure so that patient data never left Banner's secure environment, which the case study calls a critical requirement for healthcare. Chief Technology Officer Mike Reagin explained the access path: "We've built our stack with Amazon Bedrock, so the Anthropic models are readily accessible." The 30-day figure describes the proof of concept.